# A one-way switch: how Access Transparency starts in an EFS provider's workspaces

Access Transparency has no off position once it starts in a workspace that belongs to the organization carrying a company's Enterprise Frontier Safeguards (EFS) customer traffic. The feature is a Compliance API record of Anthropic personnel accessing the organization's data, limited to what Access Transparency covers.

Companies that offer EFS to their customers follow a workspace-level set of rules on Claude Platform, Claude Platform on AWS, and Claude Models on Google Cloud (Anthropic managed). If one of these rules conflicts with the general Access Transparency rules, or with the Access Transparency check in the EFS guide, the workspace-level rule applies.

Four actions start it, whether the workspace is new or existing:

1. Turning on EFS.
2. Turning off Anthropic Human Review.
3. Attaching a bucket.
4. Attaching a customer-managed key.

Anthropic can refuse the third and fourth actions while Human Review remains on. Registering a bucket is a different act from attaching one, and registration alone leaves Access Transparency off.

Consider an administrator who opens an existing workspace's **Data retention** page in the Claude Console. She selects **Enterprise Frontier Safeguards**, picks the company's bucket for both storage settings, adds a key if the company uses one, and saves. Should the page ask about end users, she gives the same answer as when creating an EFS workspace. That save turns on EFS and, with it, Access Transparency for good.

The effect stops at the workspace boundary. Sibling workspaces in the same organization produce no records, with one exception: an organization that already has Access Transparency on as a whole. Recording isn't instant either, since it can begin up to 2 hours after the feature turns on.